**A chat box that stays open while Claude calls tools**

If an interface lets people keep typing during a tool loop, their words need a place in the next Claude API request. First check the assistant turn. When it used programmatic tool calling, or called a server tool whose result hasn't arrived, hold the words for the following user message, because the results message is limited to tool results. Otherwise, include them before sending the results message, as a text block positioned after its final `tool_result` block.